`create` and `str_replace` each carry a rule that a handler for the Claude API's text editor tool (`text_editor_20250728`) enforces. `create` writes `file_text` to `path` and overwrites whatever is there, so the handler makes a backup when the file already exists. `str_replace` swaps `old_str` for `new_str` at exactly one place. If `old_str` matches 0 times or more than 1 time, the command is an error.